Noor supports internal tools at a design agency. She wants her notification bot to say something different when a GitHub link is set up for the first time than when someone switches an existing one back on.

The Compliance API activity feed separates the two cases. A `claude_github_integration_created` activity from `GET /v1/compliance/activities` records that a GitHub integration was enabled for the organization. It can include `enabled`, which says whether the integration is enabled after the change, and `previous_enabled`, which says whether it was enabled before. `previous_enabled` is null when the integration had never been configured, so null points to a first setup and `false` to an integration that was off. The activity can also include an `attestations` array.

The `claude_github_integration_deleted` activity, recorded when an integration is disabled, has optional `enabled` and `previous_enabled` fields too. All these fields are optional, so the bot should tolerate their absence.